**Finance is reconciling our Claude spend. Does the cost the analytics API reports include our discount and our credits?**

The discount is included and the credits aren't. Every row from `GET /v1/organizations/analytics/cost`, the cost endpoint of the Usage and Cost Analytics API (beta), has a `cost` object with four fields:

- `amount`: the cost after discounts and before any credits are applied
- `list_amount`: the cost at list prices
- `currency`: always `"USD"`
- `requests`: the request count

So `amount` is the discounted figure with no credits subtracted, and `list_amount` lets finance compare it against list pricing. A row might show `"amount": "41280.000000"` beside `"list_amount": "51600.000000"`. Both are expressed in cents, which makes them $412.80 and $516.00.